**Timeline: Claude models and software vulnerabilities, as told on Anthropic's cybersecurity solutions page**

**A year before the page was written.** The strongest AI models could notice security flaws, Anthropic says, but could not exploit them reliably.

**March 2026.** Mozilla shipped fixes for vulnerabilities found by Claude Opus 4.6. Anthropic describes Opus 4.6 as the model that found hundreds of bugs in open source software that had survived decades of human review.

**The April release.** Working with Claude Mythos Preview, Mozilla shipped an additional 271 fixes, more than 20 times its monthly average. In Mozilla's review process the model expands what gets reviewed, and humans decide what gets patched. Firefox CTO Bobby Holley said, "Defenders finally have a chance to win, decisively."

**At the time of the page.** Anthropic reported that Claude Mythos Preview was the first model to get through the sandbox protections of modern browsers and operating systems consistently, while rival frontier models still stopped there. It judged defenses resting on the prior year's assumptions to be already behind. Claude Mythos 5 had since joined Mythos Preview, and Anthropic described both as significantly stronger in cybersecurity, especially in exploit reasoning. Because that capability carries the greatest potential for misuse in security, Anthropic was limiting initial access to a small number of partners through a program called Project Glasswing.

**The months ahead, as forecast.** Anthropic's position was that frontier models already outperformed all but the most skilled humans at finding and exploiting vulnerabilities. It expected those capabilities to spread across AI models within months and become widely accessible to everyone, including attackers.